**Q: My understanding is that shared state keeps running if an agent dies, while an orchestrator failure takes everything down. Correct?**

A: Yes, that matches Anthropic's account in its April 10, 2026 post "Multi-agent coordination patterns." In the shared state pattern, agents coordinate by reading and writing a persistent store directly, which removes the coordinator as a single point of failure. If any one agent stops, the others continue reading and writing. The post contrasts this with orchestrator systems, where a lead agent delegates work, and also with message-bus systems, where a router delivers events to subscribed agents. In those designs, a coordinator or router failure halts everything.